"Urgent", "ASAP", "high" and "critical" all turned up in one week as priority labels in a property manager's maintenance inbox. The Ruby app that has Claude triage tenant messages recognizes only three levels, so the developer maintains a growing table of synonyms.

Structured outputs on Claude Platform, which fits Claude's JSON reply to a schema, makes the table unnecessary when the field is an enum, a field limited to a fixed set of values. The Claude Ruby SDK declares one with `Anthropic::EnumOf[:a, :b]`, listing the permitted values as symbols:

```ruby
class Ticket < Anthropic::BaseModel
  required :summary, String
  required :priority, Anthropic::EnumOf[:low, :normal, :emergency]
end
```

The `priority` value is now constrained to the three listed entries. The app sends the class with `output_config: { format: Ticket }` on a supported model, for example `Anthropic::Model::CLAUDE_OPUS_5_6`, and reads the result from `message.parsed_output`.